A developer building a real-estate comparison tool knows that a session caps how many child threads it can have. She has written a home-made batcher that spreads large neighborhood analyses across several sessions to stay under that cap. The analyses are workflow runs in Claude Managed Agents (beta): programs written by the agent, whose agents work in session threads that the server creates as the workflow needs them.

The child-thread cap is no reason for the batcher, because a run's threads are exempt from the session's child-thread limit. Runs have their own limits, and she should plan around those: 64 threads working at once in one run (a number the API doesn't guarantee), and 1,000 agents started over the run's whole life.